Hana changed a setting on her company's LLM gateway after lunch, started a new session in Claude Desktop, and noticed that the morning's warning didn't return. She is about to tell her team that the problem is fixed, but the missing warning isn't evidence.

That morning she saw the card **Auto mode switched to its built-in safety check for this session**. It appears in a Code session on the device when Claude Code's built-in check reviews Claude's actions in place of the model provider. After a user selects **Continue**, the card stays hidden for 24 hours in that user's sessions on the same computer. For repeat tests of a gateway's Auto mode checks, Hana should rely on the diagnostic report: go to **Help > Troubleshooting > Generate Diagnostic Report** and select **Export to file**. A Code session on an SSH host doesn't write its Auto mode lines there.